`VIDEO_SDK_TOKEN_ENDPOINT` names the endpoint from which an iOS app fetches its Zoom Video SDK token. The Video SDK iOS reference in the Zoom plugin, a partner-built Claude plugin in Anthropic's knowledge-work-plugins repository, lists it as required and describes it as the "Token fetch endpoint used by iOS app". Unlike the key and secret, which are found under App Credentials in Zoom Marketplace, its value comes from the developer's own backend config.